An event-planning app's developer is writing help text for colleagues who get stuck in Cowork. One tester attached a venue contract, was blocked by company policy, selected **Restart from here**, and was blocked again.

The block comes from Inference hooks, a Claude Enterprise feature in which the organization's AI security server returns an allow or deny verdict before the model runs. **Restart from here** resends the whole message unchanged, so the server sees the same content.

The help text needs two branches. When the denied content is text in the user's latest message, the user edits that message, keeping in mind that the edit resends attached files. When the denied content sits in a file or in an earlier message, the user selects **New task**. The tester's contract is a file, so **New task** is the right choice.